Which research workspaces and conversations appear in Claude depends on the account behind the connection: a user sees those that their own Remesh account can access, and no others. This is how permissions work for the Remesh connector, the Claude marketplace listing for the Remesh research platform. A second condition applies to using it, namely that a Remesh subscription is required.